Priya runs IT for a logistics company whose analysts use Claude Desktop on 3P (the third-party deployment, set up through managed-configuration keys) against Google Vertex AI. Her cloud team handed her a service-account JSON file and asked that the app authenticate with it, not with whatever Google credentials each laptop happens to have.

The key she needs is `inferenceVertexCredentialsFile`, shown in the app as "GCP credentials file path". It is a string, available since version 1.2581.0, and it takes the full path to the service-account JSON file. Priya places the file on each machine and enters its complete path in the MDM profile, where it needs no user approval. If she leaves the key unset, Claude Desktop uses Application Default Credentials instead. The key is labeled Consent required, so a path delivered by a bootstrap server may first wait for the user's approval.